**Handling Windows computers when sandboxing becomes mandatory**

Because Claude Code's Bash sandboxing works on Windows only inside WSL2, native Windows computers need a decision ahead of policy deployment. How the organization delivers its policy shapes that decision. Server-managed settings also arrive on native Windows computers, so organizations using them should move their developers to Claude Code in WSL2. An organization that uses MDM or a `managed-settings.json` file can instead send the policy only to macOS and Linux computers, which is the option of skipping Windows.